An IT administrator, Samuel, has been emailing developers a list of Claude Code options to set by hand, with no way to know who followed it. Managed settings are the organization-level answer. He writes the policy once as JSON and has three routes for delivering it: a file named `managed-settings.json`, the same JSON through MDM, or server-managed settings in the claude.ai console.

```json
{
  "requiredMinimumVersion": "2.1.285",
  "cleanupPeriodDays": 7
}
```

His first draft has a `//` note above each key explaining its purpose to colleagues. Those notes have to come out before deployment: Claude Code doesn't accept comments in a settings file, so the content must be valid JSON with none. When he starts from an example, he swaps in his own organization UUID, server URL and marketplace, and deletes the keys he doesn't want.